**Worked Example: Preparing Products for a Sales Channel with Merchkit and Claude**

Consider a retailer's ecommerce team that keeps its products in Merchkit, a product catalog available as a plugin in the Claude marketplace, and wants those products ready for Wayfair. The sequence below uses capabilities that Merchkit's listing describes.

**Audit first.** A team member asks Claude to check channel readiness for Wayfair. The Merchkit plugin shows which attributes a product is missing for that channel and names the specific issues to fix. The same audit works for Amazon, Google Shopping or any channel the team sells on.

**Find the extent of the problem.** Next, the team member searches the catalog. Merchkit lets users locate products and data gaps by SKU, attribute value or missing data, so a search for missing data can turn up other items with gaps. Inspection covers variants, images, vendors and categories as well as products.

**Fill the gaps.** With the affected items identified, the team member turns to enrichment. Products and attribute values can be created and updated one at a time or in bulk, so a single product and a large batch are both within reach. In the words of Merchkit's listing, users can "let Claude fill the gaps that make products invisible to shoppers and AI agents."

**Confirm the write.** The catalog does not change yet. According to Merchkit, each write tool previews the exact change before it applies, and nothing is written until the user confirms. The team member reads the proposed attribute values and confirms them, and only then are they written.